An open-source maintainer gets a report from a user on a Claude Code release before v2.1.323: his mod wipes out other mods' content above the prompt. He plans to wrap the result of `await next(e)` in a `Box` so that later mods' drawings survive, and to give the wrapper a fixed width for neatness.

The wrapping is the right change for those releases, where all mods shared one drawing in the band. The fixed width is not. To keep the tree valid, the `Box` holding that result, and any `Box` that encloses it, can't have any of these props:

* `width`, `height`, `minWidth`, `minHeight`
* `position`, `top`, `left`, `right`, `bottom`
* `display`, `overflow`

He drops the width and checks the outer boxes too. The user could also update Claude Code, because from v2.1.323 each mod draws in its own row.